A teaching assistant named Hye-jin is using Claude Code to sort student submissions. Claude tries to open a file, gets an error, and then opens it successfully a moment later. She wants to know how it recovered without her help. The transcript shows:

```text
Error: No such tool available: read. Tool names are case-sensitive: call Read instead.
```

The first part is Claude Code's standard error for a call to a name that isn't in the session's tool list. The second sentence is a hint. When Claude Code can tell why a tool is missing, it adds a sentence after the tool name that either gives the reason or names the tool to call instead. Here, `read` should have been `Read`. The hint appears only when the cause is known. Claude receives the whole message as the call's result, and the turn continues.